Emptying the queue of unmovable entries is what lets a stuck Claude Code session go to the background. A queued message that can't move, like one with an IDE selection, leaves only after Claude reads it. A queued command or `!` shell command leaves when it runs at the turn's end, or when you take it back and clear the input box, though a `!` command stays put if anything else is queued. Then press `←` a second time. These steps resolve the notice beginning `Cannot open agents`.